Priya bakes on the early shift and tracks her meals, weight, and sleep in three different apps. She wants to compare them, and she also hopes Claude could fix a weight she mistyped last week.

Claude for Android handles the comparison through Health Connect, the Android platform that collects data from connected fitness apps. With her permission, it reads body measurements (weight, height, body mass index, body fat percentage), sleep data (total sleep time, sleep stages, time in bed), and nutrition data (calories consumed, macronutrients, hydration, and micronutrients if she tracks them).

It can't make the correction. Access is read-only, so Claude cannot write or modify Health Connect entries.

These features are in beta for Pro, Max, and Ultra plans only, on Android 14 or later, for users in the US. Claude isn't a medical device and gives no medical guidance.